Curve trade ideas can come from examining the swap curve together with government and inflation overlays, and the LSEG Financial Analytics Plugin handles that analysis through its `/analyze-swap-curve` command. How swap curves are constructed, how curve trades work and how real rates are analyzed make up the content of a related skill in the plugin, which is called `swap-curve-strategy`.